Claude Fable 5.1's `medium` effort level captured most of the gain that higher effort offered on the 44 fully graded DeepResearch Bench II research tasks in Anthropic's November 3, 2026 measurement. Starting from `low` at $3.85 USD per task, `medium` cost $4.77 USD and scored 1.9 points higher (95% interval 0.6 to 3.1). The `high` level cost $6.10 USD per task and scored 2.3 points above `low` (1.3 to 3.3).